**Q: I review PIAs drafted with the claude-for-legal privacy plugin. If one cites no earlier triage, I take it the draft should tell me that nothing was found?**

Correct. The `pia-generation` skill in the privacy-legal plugin (anthropics/claude-for-legal) scans the outputs folder for prior work before writing a Privacy Impact Assessment (PIA). If it finds no prior output, it tells Claude to say so explicitly, with this wording: "No prior triage or PIA on this activity in outputs folder; this is a cold start". The statement exists for someone in your role. It lets the reviewing attorney know that the check ran and that it found nothing to reconcile.